**I've never logged in to Claude, but I've been asked to make the KMS key for it. What do I need in hand?**

Three things let you create a Google Cloud KMS key for Claude customer-managed encryption keys (CMEK):

- **Permissions:** `roles/cloudkms.admin` or equivalent, so you can create key rings and keys and set IAM policy on them.
- **The API:** the Cloud KMS API turned on in Google Cloud.
- **The Anthropic organization ID:** the UUID without the `org_` prefix, which goes in the key's label in lowercase.

Ask a colleague with Claude access for the ID. They can copy it from the Organization page in Claude Console settings, or from **Organization and access** under **Organization settings** in claude.ai.